Before her music-lesson app can join any call, Hana has to get the video library running in her Windows program, and she wants to detect a failed startup right away.

The Zoom plugin in Anthropic's knowledge-work-plugins repository shows how in its Windows example for the Zoom Video SDK. Initialization takes three steps. `CreateZoomVideoSDKObj()` returns an `IZoomVideoSDK*`, which the example stores in the global `g_sdk`. The code then fills a `ZoomVideoSDKInitParams` struct with settings and passes it to `initialize(params)`.

```cpp
g_sdk = CreateZoomVideoSDKObj();
if (!g_sdk) {
    std::cerr << "Failed to create SDK object" << std::endl;
    return false;
}

ZoomVideoSDKInitParams params;
params.domain = L"https://zoom.us";

ZoomVideoSDKErrors err = g_sdk->initialize(params);
if (err != ZoomVideoSDKErrors_Success) {
    std::cerr << "SDK initialize failed: " << err << std::endl;
    return false;
}
```

The excerpt shows one of the settings that the example fills in. Two checks catch failure: a null SDK pointer, and any return value other than `ZoomVideoSDKErrors_Success`.